An astronomy club's observing helper copies each reply from Claude into its own message class, which has slots for the answer and one kind of reasoning. Anything else is silently skipped, and some follow-up questions fail with a 400:

```text
messages.{i}.content.{j}: `thinking` or `redacted_thinking` blocks in the latest assistant message cannot be modified. These blocks must remain as they were in the original response.
```

The class is missing a type. The Claude API returns thinking, Claude's reasoning before an answer, in two block types: `thinking` and `redacted_thinking`, the redacted thinking block. An application sends both back in later requests.

So the helper should store each assistant turn whole and resend it unchanged, in the same order. The affected block can sit in any assistant turn, despite the word `latest`. The blocks also stay in their `assistant` message, since a thinking block placed in a `user` message is rejected.